**What goes in the `{directory_connector_id}` slot of the URL?**

Put in the ID of the connector's listing in the connector directory. These IDs are prefixed `mcpd_`. In the Get Connector Request endpoint, `GET /v1/organizations/connector_requests/{directory_connector_id}`, the `directory_connector_id` path parameter is a string holding that listing ID.

If you already have a Connector Request or a Connector Request Block in hand, you don't need to look elsewhere: the `directory_connector.id` value on those objects is the same ID, so you can copy it straight into the path. The endpoint is part of the beta Connectors API, available only to Claude Enterprise organizations.